**I'm terrible at remembering what I called things. I assume that if I connect Google Drive to Claude, I still have to give it the exact filename before it can find anything, right?**

No, the exact name is not required. According to the Google Drive listing in the Claude marketplace, Claude connected to Google Drive can find specific documents even when you don't remember precisely what they are called. Searching through your documents is one of the main purposes of the connection, and the listing includes a tool named `search_files` among the tools it provides. Finding project notes is one of the uses that the listing names, so a set of notes with a half-forgotten title is the sort of document it says Claude can locate.